The file `managed_agents/example_data/memory_distill/transcripts/00-maintainer-notes.md` in the anthropics/claude-cookbooks GitHub repository is sample data for the cookbooks on Claude Managed Agents, Anthropic's hosted runtime for stateful, tool-using agents. Its folder is named `transcripts`, but the file describes itself differently: "Not a transcript: a developer copied these out of a team chat so the memory would have them." Titled "Notes from the tidewick maintainers' channel (pasted by hand)", it lists decisions by the maintainers of a sample project called tidewick, dated from 2026-01-14 to 2026-03-03, and ends with one open question that has no decision.